An application using the Claude API can see no errors and still be slower than it was before threading. This happens when a call that was meant to continue a message thread cannot proceed and the full conversation is uploaded again, which costs more time than an unthreaded call would have. The SDK helper may handle the resend itself or abandon the thread, and in either case the calling code may hear nothing about it.